**Q: I added `sandbox.network.deniedDomains` to the Enterprise Admin Console's Claude Code JSON, figuring that would enable the sandbox. Bash commands still reach those domains. Why?**

Sandbox settings in that JSON apply only when the sandbox is already on, and the JSON can't turn it on. Three things can: the console's **Allowed egress hosts** field, the computer's managed settings, or a developer's own settings. **Allowed egress hosts** sandboxes Bash commands on macOS, Linux, and WSL2, but not on native Windows or when the list has a `*` entry.

With the sandbox on, Claude Code applies `sandbox.filesystem.denyRead`, `sandbox.filesystem.denyWrite`, and `sandbox.network.deniedDomains` as lists. It applies `sandbox.allowUnsandboxedCommands` and `sandbox.autoAllowBashIfSandboxed` when they're `false`.